The steps of Farid's skill are finished, but the agency account manager still wants to show Claude what a typical request looks like and what to do when a familiar error appears. Two sections of the `SKILL.md` template recommended in Anthropic's "The Complete Guide to Building Skills for Claude" cover those needs in a skill's main file:

```markdown
## Examples

### Example 1: [common scenario]
User says: "Set up a new marketing campaign"

Actions:
1. Fetch existing campaigns via MCP
2. Create new campaign with provided parameters

Result: Campaign created with confirmation link

## Troubleshooting

### Error: [Common error message]
Cause: [Why it happens]
Solution: [How to fix]
```

Each Examples entry takes a common scenario through "User says," "Actions" and "Result." Each Troubleshooting entry names a common error message, then gives its Cause (why it happens) and Solution (how to fix it). Farid can add more of either as needed.